A developer who needs C++ code to subscribe to and display video in a Windows application built on the Zoom Video SDK can find an example on GitHub. The code uses the Canvas API, through which the SDK draws video straight into the application's window, and it is described as "complete working code". It ships with the Zoom plugin for Claude, kept under `partner-built/zoom-plugin` in the `anthropics/knowledge-work-plugins` repository, and the file is named `video-rendering.md`.